**The `clear_tool_uses_20250919` context edit**

`clear_tool_uses_20250919` is the Claude API's native tool-result clearing, which replaces old tool outputs with placeholders. It handles token counting and triggering server-side, preserves the pairing of `tool_use` and `tool_result` blocks, and lets specific tools be exempted from clearing. Exemption is useful when the memory tool is also active. These Python arguments enable it together with the `context-management-2025-06-27` beta:

```python
betas=["context-management-2025-06-27"],
context_management={
    "edits": [{
        "type": "clear_tool_uses_20250919",
        "trigger": {"type": "input_tokens", "value": 30_000},
        "keep": {"type": "tool_uses", "value": 4},
        "clear_at_least": {"type": "input_tokens", "value": 10_000},
    }]
},
```